**Q: In a model built with the dcf-model skill, a negative working capital change means cash is being freed up, right? Just making sure I'm reading the sign correctly.**

A: That reading is correct. The dcf-model skill in the model-builder plugin of Anthropic's financial-services repository treats a negative number as a source of cash, a working capital release, and a positive number as a use of cash, a working capital build. The change in net working capital is subtracted when unlevered free cash flow is calculated, so a negative figure raises cash flow. The skill calculates this line as a percentage of the change in revenue (delta revenue), with a typical range of -2% to +2% of that revenue change.